If the cosign loop for an MCP tunnel release in Claude Enterprise prints a single success line and stops, the next artifact failed its signature or provenance check, because the loop exits at the first failure. That release must not be deployed. A deployable release passes both checks on the chart, `tunnel-gateway`, and `tunnel-client`. You then deploy by those digests, and copy the release over if you use a private registry. The sign of success is three lines that start with `Verified`.